A junior administrator at a nonprofit created the Entra app, added its permissions, and told the fundraising team that Claude could now read their calendars. Each person who tries to sign in is stopped by `AADSTS65001`, admin consent required.

The team uses the local Microsoft 365 connector, which Claude Desktop on 3P runs on each device to call Microsoft Graph directly. It signs in through the local-mode app, a public client app registered in Microsoft Entra for this connector alone. `AADSTS65001` means that this app's Microsoft Graph delegated permissions were not admin-consented. The fix is on the registration: re-check the consent step and grant admin consent for those permissions. The one-command registration that the Enterprise Admin Console shows approves the permissions for everyone in the organization as it creates the app.